**Q: Where do field descriptions go when a Claude tool is defined from a Rust struct?**

A teammate said the Anthropic Rust SDK can turn a struct into a tool. How do I explain to Claude what each field means, and how does the tool get into the request?

**A:** Write ordinary doc comments. Derive `serde::Deserialize` and `schemars::JsonSchema` on the struct, and the `schemars` crate generates the JSON schema from both the type and its doc comments, so no hand-written schema is needed. `Tool::for_type` creates the tool, `.description()` describes it, and the params builder's `.add_tool()` attaches it:

```rust
// cargo add anthropic schemars serde --features anthropic/schemars,serde/derive
#[derive(serde::Deserialize, schemars::JsonSchema)]
struct GetWeather {
    /// The city to look up
    city: String,
}

let tool = Tool::for_type::<GetWeather>("get_weather").description("Get the weather in a city");
let params = MessageCreateParams::builder()
    .model(Model::ClaudeOpus5_6)
    .max_tokens(1024)
    .add_tool(tool)
    .messages([MessageParam::user("What's the weather in Paris?")])
    .build();
```

The SDK is in beta.